**Anatomy of a Self-Documenting Slash Command**

The plugin-dev plugin in the GitHub repository anthropics/claude-plugins-official includes a command-development skill, and one of that skill's reference files, `documentation-patterns.md`, gives strategies for writing Claude Code slash commands that are self-documenting and maintainable. Its premise is that well-documented commands are easier to use, maintain and distribute. It says that documentation should be embedded in the command itself, where users and maintainers can reach it immediately.

A slash command is a Markdown file, and the reference's complete template arranges that file in three layers.

The first layer is YAML frontmatter, a block of configuration fields between `---` lines. The template uses four fields:

```markdown
---
description: Clear, actionable description under 60 chars
argument-hint: [arg1] [arg2] [optional-arg]
allowed-tools: Read, Bash(git:*)
model: sonnet
---
```

The `description` is meant to be clear, actionable and under 60 characters. The values shown for `argument-hint`, `allowed-tools` and `model` are the template's examples.

An HTML comment block, written between `<!--` and `-->`, forms the second layer and holds the documentation. Four metadata fields open it:

```markdown
<!--
COMMAND: command-name
VERSION: 1.0.0
AUTHOR: Team Name
LAST UPDATED: 2025-01-15
```

Eight labeled sections follow these fields in a fixed order in the template: PURPOSE, USAGE, ARGUMENTS, EXAMPLES, REQUIREMENTS, RELATED COMMANDS, TROUBLESHOOTING and CHANGELOG.

Last comes the command implementation, which the template places under the heading `# Command Implementation`. This layer carries the prompt content, explains what will happen, guides the user through the steps and provides clear output.